Students can enter a language school's in-app Zoom classes without trouble, but Marco, who built the app, is stuck on the flow in which the teacher opens the class.

The Meeting SDK triage intake in the Zoom plugin, a partner-built Claude plugin in the anthropics/knowledge-work-plugins repository, treats these as two separate cases in the Zoom Meeting SDK. Joining a meeting as an attendee uses `role=0`. Starting a meeting as host uses `role=1`. Starting as host also needs a ZAK, short for Zoom Access Key, when the platform or SDK flow requires one.

For Marco, the students are joining and the teacher is starting. He checks that the teacher's path uses `role=1` rather than `role=0`, then checks whether his platform or SDK flow calls for a ZAK and, if it does, whether he has one.